Consider a turn in which Claude requests a webpage and, in the same group of parallel calls, invokes a tool that your application runs. The Claude API replies with `stop_reason: "tool_use"` and holds the retrieval until your client `tool_result` blocks come back. In every other case the API gets the page within the request and inserts the result itself, and you supply no `tool_result` for it. That is how web fetch behaves, because it is a server tool.